A data analyst who recently started using Claude Code wants to know where Anthropic keeps the add-ons it builds itself, and which catalog she should install them from. Both are in one place: the GitHub repository anthropics/claude-plugins-official. Its README, titled "Claude Plugins", describes it as holding Anthropic's own plugins for Claude together with the `claude-plugins-official` marketplace for Claude Code. A marketplace is the listing that Claude Code's plugin system installs plugins from.

The repository therefore serves her in two ways. She can read the files of the plugins that Anthropic develops and maintains, which sit in the `/plugins` folder. She can also use the marketplace name when installing, since it appears after the `@` sign in the install command:

```
/plugin install {plugin-name}@claude-plugins-official
```